**What an older `ant__` tool name means for the next update**

`ant__` may still appear at the start of an existing custom tool's name in Claude Managed Agents (beta), even though new custom tools can't use it. An agent that has such a tool accepts an update under one condition: the update must send `tools` (`Tools` in C# and Go), and that list must not contain the `ant__` name. In practice, the next update has to rename the tool or remove it.